**Q: If I remember correctly, a Zoom Cobrowse session survives a page refresh only if it reconnects within about two minutes. Do I have that right, and are there other timers I should know about?**

Yes, the window is 2 minutes: a Zoom Cobrowse SDK session ends if it is not reconnected within 2 minutes of a page refresh. The `zoom-cobrowse-sdk` skill in the partner-built Zoom plugin for Claude lists two more rules. Reconnection attempts are capped at 2, so the session ends after 2 failed attempts. Separately, when an agent (the support person joining the customer's page) is waiting for the customer, the session ends automatically after 3 minutes of waiting.